To keep Claude Code out of a bulky folder of generated files, Oksana had added a broad block on reading it. Later she moved her team's style instructions into that folder and linked to them from `.claude/rules/shared.md`. Her next interactive session showed:

```text
Instruction file not loaded (a Read deny rule covers it):
path: .claude/rules/shared.md
```

She was puzzled, since her block never mentioned `.claude/rules/`. The reason `a Read deny rule covers it` applies when a `Read` deny rule, a permission rule that forbids reading matching paths, matches the memory file's path as written or the place where a link on that path leads. In her case the link's destination matched.

To load the instructions, Oksana removes the deny rule or narrows it so that it no longer covers the file. She then starts a new session. If she prefers to keep the rule, the session runs without those instructions.